**Isn't destroying the resource the cleanest off switch for Claude in a Slack channel?**

No resource, no Claude. That's how I've always reasoned about Terraform, so I planned to destroy our Claude Tag channel.

**Answer:** That reasoning fails with Claude Tag (API in beta, Claude Enterprise only). After removal, a channel inherits whether Claude is on, so Claude can come back. The removal also permanently deletes the channel's settings, sessions, memory, and other Claude Tag data.

Keep the resource, set `enabled = false` in `settings`, and run `terraform apply`:

```hcl
resource "anthropic_beta_claude_tag_slack_channel" "incidents" {
  slack = {
    workspace_id = "T01ABCD2EFG"
    channel_id   = "C0123456789"
  }

  settings = {
    enabled = false
  }
}
```

Leave your other lines in `settings`, such as `instructions`, because Terraform clears a setting that you omit, except the channel's reply mode.